**Finding the reason when a mod's command hook exists but doesn't answer**

Suppose a Claude Code mod has a `command.run` hook for its `/tally` command, yet running it yields `first-mod registered /tally but no answer came back`. Two places give the reason, and they agree. One is a test of the mod that runs the command, which fails and reports it. The other is the line that Claude Code writes on skipping the hook: look for `hook skipped` together with the event name `command.run`. The debug log, available by starting with `claude --debug`, has an entry for each skip.